The next-step check in `crm-autopilot`, a skill of Anthropic's small-business plugin, asks whether HubSpot's `hs_next_step` field still reflects what was agreed in the latest email or meeting. It flags cases such as a field reading "send pricing" when a later email shows pricing was sent, or a blank field when a recent meeting explicitly set a next action. Claude is told to propose a new value, or blank if the step is completed, and to show current and proposed values side by side.